**Decision guide: choosing a mouse action in the Claude Messages API computer toolset**

The computer toolset in the Claude Messages API separates mouse work into several named actions. The goal of the step decides which one applies.

**If the goal is a single click,** pick by button. `left_click`, `right_click` and `middle_click` click the left, right and middle mouse buttons.

**If the goal is several clicks in a row,** use `double_click` or `triple_click`. Both work with the left mouse button. All five click actions act at the specified (x, y) pixel coordinate, and they fall back to the current cursor position when `coordinate` is omitted.

**If the goal is to hover,** use `mouse_move`, whose input type is `ComputerMouseMoveInput`. It moves the cursor to a given (x, y) pixel coordinate. Its description limits the action to that purpose: "Use this ONLY to hover without clicking; otherwise use a click action directly." Its `coordinate` is an array of exactly two numbers, the first counting pixels from the left edge and the second counting pixels from the top edge. The field is not marked optional for `mouse_move`, although it is optional for `scroll`.

```json
{"coordinate": [640, 120]}
```

That `mouse_move` input places the cursor 640 pixels from the left edge and 120 pixels from the top edge.

**If the goal is a drag between two points,** use `left_click_drag`, which clicks and drags the cursor from `start_coordinate` to `coordinate`.

**If the press and the release need to be separate steps,** use `left_mouse_down` to press and hold the left button at the current cursor position, and `left_mouse_up` to release it.